**Q: My Agent SDK workshop output is full of junk like `\033[96m`. How do I get clean text?**

Set `NO_COLOR=1` before running the workshop:

```bash
NO_COLOR=1 ./workshop demo
```

Those literals are ANSI color codes, the sequences that a terminal normally turns into colored text. In Anthropic's anthropics/agent-sdk-workshop repository, they show up as raw characters in two situations: your terminal doesn't support ANSI colors, or you are piping the output to a file. The same fix covers both, so use it whether you are reading the demo in a terminal without color support or saving a run to a file.